**Building a catalog of plugins not yet installed**

A developer-experience engineer wants an internal page showing what colleagues could still add to Claude Code. This command supplies the data:

```bash
claude plugin list --json --available
```

His first attempt crashes because the script loops over an array. With `--available`, the output is one object with two fields. `installed` is the array of installed-plugin objects. `available` has one object for each marketplace plugin that isn't installed, or is installed only for other projects.

Each `available` entry has `pluginId` (written `name@marketplace`), `name`, `marketplaceName`, and `source`, which is a string for a relative path and an object otherwise. `description` and `version` appear when the marketplace entry has them, and `installCount` appears when Claude Code has a count for the plugin. The `--available` flag has no effect without `--json`.